**`off reason=network_or_provider`**

`network_or_provider` is one reason that can end the `auto mode server check` line in a Claude Code self-hosted runner's log, signaling that a model request went without auto mode's server-side review. The fix is to have your proxy or gateway pass the review request and results through. With no proxy or gateway in the path, report an issue to confirm whether your provider and region have the review. This applies to self-hosted environments (public beta, Team and Enterprise plans) with v2.1.341 or later on runner and session; the log wording can change in any release.